**Design note: what carries over after an MCP tunnel compromise**

An intruder who holds the connect token and a certificate's private key from a Claude Enterprise MCP tunnel stack can run a proxy that Anthropic trusts and read your requests. The response shuts the tunnel down and replaces it, and little of the old setup survives.

*Connectors.* Custom connectors aimed at the old tunnel domain are removed by an Owner under **Organization settings > Connectors**, unless someone has removed them already. They are added again with new URLs for the new tunnel.

*OAuth credentials.* Every server that the tunnel routes to, authorization servers included, has its issued OAuth tokens and secrets rotated. Rotation is one of three investigation steps. The other two are contacting your Anthropic account team, with a report of any failed revoke, and searching the saved tunnel logs and MCP server logs for unrecognized activity.

*Stored credentials.* Deletion covers your own certificate authority (CA), if you deployed one, and other backups, which go when no install uses the CA. One copy may survive: if the security team needs evidence, it goes into encrypted offline storage first and is kept. On Docker Compose, give the full path so that other `data` directories are protected:

```bash
sudo rm -r /path/to/mcp-tunnel/data
```

*Infrastructure and files.* A cluster or host that could be compromised is rebuilt or replaced, and the Helm or Docker Compose setup runs with new tokens and a new CA. A tunnel whose banner said "This is a beta tunnel" also needs fresh files: chart 3 rejects the values and images of the research preview's chart 2, and an old Docker Compose `.env` can hold the old token or key.